Late on a Friday, the lone developer of a wedding-planning agent edits `compose.config.yaml`, restarts the container, sees the command finish without complaint, and goes home. On Monday the agent is unreachable.

With self-hosted Claude Managed Agents on Docker Compose, a clean exit from the restart command proves nothing about the server, because the restart succeeds even if the server can't start. Applying a change to the settings file takes two steps. Run the restart from the directory that holds the file, then check the container's state:

```bash
docker compose restart cma-server
docker compose ps cma-server
```

The output of the second command should show `healthy`. If it doesn't, the server may have failed on the edited file. An unknown key, for example, keeps the server from starting, and the error says where that key is.